`managed.policy_mode: layered` is a Claude apps gateway setting added in Claude Code 2.1.316 on October 31, 2026. In layered mode, every policy that matches a developer applies, not only the first one. Order in the list matters, because each matching policy is merged over the policies listed below it.

```
managed.policy_mode: layered
```